An event-ticketing back end occasionally throws a JSON parsing exception while connecting a venue's Claude account. The developer had assumed every failure arrives in the same tidy format.

With Claude Platform OAuth, which is in beta, the pushed authorization request (PAR) endpoint and the token endpoint usually return JSON with `error` and `error_description`, but not always. A response may have another format, possibly not JSON, when:

- `auth.claude.com` rate-limits the request;
- `auth.claude.com` has an outage;
- the `grant_type` is unknown;
- a parameter is too long.

The ticketing code should parse the body defensively and test whether `error` is a string. If it is, branch on that value. If it isn't, or the body doesn't parse, decide from the HTTP status. The format alone doesn't identify the cause, because both outages and faulty requests produce it.